**Q: Before I plan a sprint around it: is Claude's SDK-side refusal retry generally available, and which models does it cover?**

**A:** It isn't generally available yet. Client-side refusal fallback middleware is a beta SDK feature. When a request ends with `stop_reason: "refusal"`, the middleware retries it on models from a fallback list that you supply.

The beta status applies on every supported platform: the Claude API, Amazon Bedrock (bedrock-runtime included), Claude Platform on AWS, Claude Models on Google Cloud (both Anthropic managed and Google managed), and Microsoft Foundry.

Supported models:

- Fable: `claude-fable-5-2`, `claude-fable-5-1`, `claude-fable-5`
- Mythos: `claude-mythos-5-2`, `claude-mythos-5-1`, `claude-mythos-5`
- Opus: `claude-opus-5-6`, `claude-opus-5-5`, `claude-opus-5`
- Sonnet: `claude-sonnet-5-6`, `claude-sonnet-5-5`
- Haiku: `claude-haiku-5-5`